**Reading how much of a response was thinking**

To see how a Claude API response divides between reasoning and everything else, you need two numbers: all the output, and the share used for thinking. Both come with the response in the Python SDK. The total can be read directly, while the thinking count sits inside a details object that should be checked for existence first.

```python
thinking = 0
if details := response.usage.output_tokens_details:
    thinking += details.thinking_tokens
```

The total is `response.usage.output_tokens`, and the full path to the thinking count is `response.usage.output_tokens_details.thinking_tokens`.